# Proposal: Pre-Warm the Help Desk Chat's Claude Prompt Cache Before Each Shift

**Summary.** Our help desk chat runs on Claude Opus 5.6 through the Claude API with a long cached system prompt. The first question of each shift waits on a cold cache write. We propose pre-warming, which writes the cached prefix before users arrive.

**Eligibility.** Pre-warming is worthwhile only when three conditions hold together, and this service meets them:

- Users can see first-request latency. This is interactive chat, not a background job.
- The shared prefix is large enough that a cold write is noticeably slow.
- A moment exists before traffic. Ours is the start of a scheduled window; app startup, worker boot and post-deploy also qualify.

**Mechanism.** A Messages API request with `max_tokens: 0` runs prefill, writes the cache at the `cache_control` breakpoint and returns at once with `content: []`, `stop_reason: "max_tokens"` and a populated `usage` block. In the Python SDK:

```python
client.messages.create(
    model="claude-opus-5-6",
    max_tokens=0,
    thinking={"type": "adaptive"},
    output_config={"effort": "high"},
    system=[{"type": "text", "text": SYSTEM_PROMPT,
             "cache_control": {"type": "ephemeral"}}],
    messages=[{"role": "user", "content": "warmup"}],
)
```

The `thinking` and effort values shown are examples and must be changed to match production requests; otherwise the call can write an entry that real traffic never hits. The request cannot go inside a Message Batches request, which rejects `max_tokens: 0`.

**Schedule.** The TTL, or entry lifetime, is 5 minutes by default, and interval re-warms are needed only for gaps longer than the TTL. During busy hours, questions arrive more often than every 5 minutes, so no timer runs then. Evening traffic is bursty with long idle gaps. For those hours we can re-warm just under the TTL, or adopt `ttl: "1h"` and re-warm less frequently.